`event_start` and `event_delta` missing from a Claude Managed Agents (beta) stream that still delivers buffered events points to one of two causes. The connection may not have opted in: `event_deltas[]` is set per connection, so enabling it on one stream does not enable it for the whole session. Alternatively, the turn may never have touched the thread being streamed. Listing the session's threads with `GET /v1/sessions/{session_id}/threads` shows which thread ran. In Python:

```python
for thread in client.beta.sessions.threads.list(session.id):
    print(thread.id, thread.parent_thread_id)
```